**Retrospective: delays in an EFS application from Claude Platform on AWS**

A logistics company applied for Enterprise Frontier Safeguards (EFS), which is in beta, from its Claude Platform on AWS organization. Four things slowed it down.

**Signing in.** The administrator first tried to reach the Verification Portal, Anthropic's application site, directly. On Claude Platform on AWS and on Claude Models on Google Cloud (Anthropic managed), portal sign-in works only from the Console. The working path was **Open Verification Portal** on the Console's Grants or Programs page, **Apply** on the **Enterprise Frontier Safeguards** card, and **Start application**.

**The security contact.** The first nominee was available only in office hours, while the application needs a security contact reachable 24/7. The team also debated the contact's address. The rule that the contact be on the company's email domain is stated for Claude Platform.

**A hasty answer.** While a second AWS account was being linked, the portal asked whether it was for internal use or customer use, and the administrator guessed wrong. Changing that answer later can take a support request, and here it did.

**The missing email.** The team waited for Anthropic's decision email, which on these two platforms might not reach the applicant. The portal already showed **Setup isn't open for this organization yet**. Some colleagues took that for a refusal, but it means that the company is approved and that this organization can't accept the terms. The administrator clicked **Contact support**.

A refusal reads **Not eligible yet**, which also appears when an approval has ended. If that page states when a new application is possible, the company waits until then and clicks **Apply again**; otherwise it clicks **Contact support**.